Every new hire on an engineering manager's team asks the same questions: how a migration is done, how a late-night alert gets debugged, how a page should match the house style. He wants those answers somewhere both people and agents can use them.

Vercel, the web deployment platform, put such answers into skills, packaged instructions for agents based on Anthropic's open Skills spec. Andrew Qu, Vercel's Chief of Software, said questions like how to do a migration, how to debug an on-call issue and how to match the design system all became internally built skills. They are checked into mini repos dedicated to internal agent skills. Vercel's efforts to work faster, make agents perform better and get people up to speed sooner came to center on them. Qu offers no measurement of the gain: "Anecdotally, it makes us move a lot faster."